Shoppers on a camera comparison site ask a chat helper about gear, including models launched in September 2026. The helper runs on Claude Haiku 5.5, and the developer assumed that a model released on October 7, 2026 would know about September.

Release date and knowledge date are different things. The reliable knowledge cutoff is the date through which a model's knowledge is most extensive and reliable. For Claude Haiku 5.5 it is June 2026, and the training data cutoff is June 2026 as well.

| Model | Reliable knowledge cutoff |
| :-- | :-- |
| Claude Haiku 5.5 | June 2026 |
| Claude Fable 5.2 | June 2026 |
| Claude Sonnet 5.6 | October 2026 |
| Claude Opus 5.6 | October 2026 |

Switching to Claude Fable 5.2 would not move that date, whereas Claude Sonnet 5.6 and Claude Opus 5.6 reach October 2026. Staying on Claude Haiku 5.5 means supplying the newer specifications in the prompt.